**Two MCP servers share one internal machine, on ports 8443 and 9443. What goes in the self-hosted Claude Managed Agents config?**

Give `mcp.allowed_hostnames` one `host:port` entry per port, such as `mcp.example.com:8443` and `mcp.example.com:9443`. The alternative is the host alone, `mcp.example.com`, which allows every port. Pick one form, because the server doesn't start if the same host appears both ways.

Since the machine is internal, check what its name resolves to. `mcp.private_hostnames` lists the hostnames from `mcp.allowed_hostnames` that can resolve to a private address, so name the host there too if it does. That setting has no environment variable. It goes in the settings file: `compose.config.yaml` on Docker Compose, or the server Helm chart's `server.config` value on Kubernetes.